Priya maintains the backend for a small scheduling company. She wants one Node.js service that reacts when something happens in Zoom and then calls Zoom back to do something about it, and she is looking for a documented pattern to follow.

The Zoom plugin, a partner-built Claude plugin in the anthropics/knowledge-work-plugins GitHub repository, has a use-case guide for this, titled "Rivet Event-Driven API Orchestrator". The guide describes using Rivet to build a Node.js backend that combines webhook event handling with Zoom REST API actions. Both halves go through typed module clients, so listening and calling sit in the same service.

Priya can find the guide at this path in the repository:

```text
partner-built/zoom-plugin/skills/general/use-cases/rivet-event-driven-api-orchestrator.md
```